**Q: Odd one. In Claude Code, `Edit(src/**)` as an allow rule skipped `vendor/pkg/src/lib.js`, but as a deny rule it caught that file. Why the difference?**

That shape of pattern, a relative path with one directory before `/**`, reaches deeper in deny and ask rules than in allow rules.

* In an allow rule, `Edit(src/**)` matches only `<cwd>/src` and the files under it. It covers `src/app.ts` but not `vendor/pkg/src/lib.js`.
* In a deny or ask rule, `Edit(src/**)` matches a directory named `src` at any depth under the current directory, so both files match.

`Read` rules behave the same way: a `Read(secrets/**)` deny rule also applies to nested `secrets` directories. To allow every `src` directory in Claude Code, write `Edit(**/src/**)`.